**Q: After installing the Java LSP (Eclipse JDT.LS) plugin, I have to start the language server by hand in each Claude Code session, don't I?**

You don't. Once the plugin is installed, the Java language server activates automatically when you are working with `.java` files. From that point Claude Code uses the server, the Eclipse JDT Language Server, for three kinds of work on Java projects: intelligent code suggestions, error diagnostics, and refactoring operations. The plugin does have prerequisites, namely Java 17+ (JDK) and an installed `jdtls` binary, but activation of the server itself is automatic.